A project manager is scheduling an agent launch and assumes the tool for storing and reviewing run records can simply be switched on. Anthropic's article "Don't let infrastructure slow down your agent build" warns that this observability platform needs approvals of its own. An agent's transcripts contain whatever the agent read, so compliance will want to decide three things: where transcripts are stored, who can open them, and how long they are kept. The review page, where experts read transcripts, shows the same records. For that reason it has to be hosted inside the company's network, with single sign-on and a deployment approval.